Claude Desktop 4.16336.0 and later explain why a user's migration from Claude (third-party), the cloud provider app, to Claude Enterprise ended up `nothing_to_copy` or `unknown`. A missing chats or sessions folder gives `no_third_party_profile`, and one removed after the migration started gives `third_party_profile_removed`. When Claude can't confirm the folder is Claude (third-party)'s, it writes `third_party_profile_not_recognized`. A folder with no chats or sessions that Claude offers to migrate gives `no_third_party_sessions`. The state `unknown` comes with `import_record_unreadable`. All five appear in the `reason` field of `history-import-status.json`.